**Keeping tool functions and their schemas organized**

Every tool function built for Claude has a matching schema, which describes its arguments, and that schema needs a variable name in the code file. Choosing those names consistently keeps things organized. With a Python function called `get_current_datetime`, the variable repeats the function name and adds a suffix:

```python
get_current_datetime_schema = {
    # schema for get_current_datetime
}
```

The general form of this recommended convention is `function_name_schema`.